**I already bump `version` in `plugin.json` on every release of my Claude Code plugin, so git tags are just decoration, right?**

That stops being true once other plugins depend on yours. A Claude Code plugin can list another plugin in the `dependencies` array of its `plugin.json` with a semver `version` range, and those ranges resolve against git tags. When other plugins declare a version range on yours, tag each release in git.

Claude Code has a command for this. Run it in your shell from the plugin directory:

```bash
claude plugin tag --push
```

It creates a tag in the form `{name}--v{version}`, and `--push` sends that tag to `origin`.